# Breakout Rooms in the Zoom Windows Meeting SDK: The Role Model

Anthropic's knowledge-work-plugins repository on GitHub contains a partner-built Zoom plugin, a Claude plugin for planning, building and debugging Zoom integrations. Its meeting-sdk Windows skill includes a breakout rooms example guide, written with C++ code, that shows how an application manages breakout rooms through the Zoom Windows Meeting SDK. The guide abbreviates "breakout room" as BO, and the SDK's type names use the same abbreviation.

According to that guide, breakout room functionality works with both Default UI and Custom UI.

Control over breakout rooms is divided among five distinct roles, and each role is represented by an interface of its own:

- Data, through `IBOData`
- Admin, through `IBOAdmin`
- Creator, through `IBOCreator`
- Assistant, through `IBOAssistant`
- Attendee, through `IBOAttendee`

The roles are not mutually exclusive. One user can hold several of them simultaneously, and the guide lists three typical combinations. A host has Creator, Admin and Data. A co-host has Admin and Data. A regular participant has Attendee and Data.

Reading these combinations side by side shows how the roles are distributed. Data appears in all three. Creator appears only in the host's set, and it is the one role that separates the typical host from the typical co-host. Attendee belongs only to the regular participant's set, and Assistant is absent from all three. The guide describes these combinations as typical, not as the only ones that can occur.